Kate Hostetler, Senior Product Marketing Manager at Miro, was asked by Anthropic what patterns she notices in how teams across Miro adopt AI. What they get right, she answered, is starting with a real problem, "usually the repetitive one that eats their day." Her reason was that the payoff is obvious there and adoption sticks. The remark appears in Anthropic's Q&A on how Miro's champions run their week with Claude Cowork.